cubic's effect on shipping speed is one of the headline results in Anthropic's customer case study on the Claude-powered code review platform. The case study reported that teams shipped code 28% faster after two weeks of using cubic. It also said that these teams kept high quality standards while they gained the speed.